# How to create a Managed Agents session on Amazon Bedrock with curl

Managed Agents is a beta API, and on Amazon Bedrock you start a session by sending a `POST` to `/anthropic/v1/sessions` on the regional Bedrock host. These steps use curl from a shell.

**1. Export your AWS values.** The command reads `AWS_REGION`, `AWS_ACCESS_KEY_ID`, `AWS_SECRET_ACCESS_KEY` and `AWS_SESSION_TOKEN`. It authenticates with AWS Signature Version 4 (SigV4): `--aws-sigv4` names the signing scope, `--user` carries the key pair, and the session token travels in the `x-amz-security-token` header.

**2. Gather three identifiers.** You need an agent ID, the ARN of the sandbox where built-in tools run (`environment_id`), and the ARN of the IAM role the session will run as.

**3. Send the request.**

```bash
curl https://bedrock.$AWS_REGION.amazonaws.com/anthropic/v1/sessions \
    -H 'Content-Type: application/json' \
    -H 'anthropic-version: 2026-10-21' \
    -H 'anthropic-beta: managed-agents-2026-04-01' \
    --aws-sigv4 "aws:amz:$AWS_REGION:bedrock" \
    --user "$AWS_ACCESS_KEY_ID:$AWS_SECRET_ACCESS_KEY" \
    -H "x-amz-security-token: $AWS_SESSION_TOKEN" \
    -d '{
          "agent": "agent_011CZkYpogX7uDKUyvBTophP",
          "environment_id": "arn:aws:bedrock-agentcore:us-east-1:111122223333:runtime/example-sandbox-a1b2c3d4e5",
          "execution_identity": {
            "role_arn": "arn:aws:iam::111122223333:role/ExampleRole",
            "type": "aws_role"
          },
          "initial_events": [
            {
              "type": "user.message",
              "content": [{"type": "text", "text": "Summarize claim 2291."}]
            }
          ],
          "title": "Claim 2291"
        }'
```

Passing `agent` as a plain ID string pins the agent's latest version for this session. The `user.message` event in `initial_events` is the first message. When a session has no S3 resource and no S3 skills folder, a request with `initial_events` can wait for the sandbox and fail if the sandbox does not start.

**4. Read the reply.** The session object echoes `title` as `"Claim 2291"`; that human-readable name stays null until it is set. Because the body has no `working_directory`, the default applies and the response shows `/mnt/workspace`, the absolute sandbox path where the built-in tools start.